Repeating the same investigation, lengthening the worksheet, or merely swapping notation does not count as a valid extension for above-level science students. An acceptable extension has to demand new thinking that the at-level student isn't already doing. Anthropic's `k12-lesson-differentiation` skill, which adapts lessons into below, at and above tiers, sets out this check in its science reference under rule R7 and calls it the above-level extension quality test.